An online furniture shop regenerates its product descriptions once a month with Claude Sonnet 4.6. The job sends about 20 million input tokens and gets back 4 million output tokens through ordinary calls, and the developer wants to shrink the bill without changing models.

Claude Sonnet 4.6 (`claude-sonnet-4-6`) has a base price of $3 per million input tokens and $15 per million output tokens. At those rates the monthly job costs $60 for input and $60 for output, or $120.

Submitting the same work through the Batch API earns a 50% discount on both input and output. The effective rates become $1.50 and $7.50 per million tokens, and the job drops to $60. Since an output token on Claude Sonnet 4.6 costs five times an input token, shorter descriptions also cut the total quickly.